Getting a month's payroll totals for a close takes two Gusto reads in Anthropic's Small Business plugin. Contractor figures, `total.wages` and `total.reimbursements`, come from a read bounded by the month's first and last day. Payroll figures, `totals.gross_pay`, `totals.employer_taxes`, `totals.employee_taxes`, `totals.net_pay` and `check_date`, come from a list filtered to check dates inside the month. The month-end-prep skill specifies the reads and their parameters:

```
list_contractor_payments   start_date, end_date, group_by_date=true
list_payrolls              include=totals
```